**`updatedToolOutput` and `updatedMCPToolOutput` in Claude Code**

`updatedToolOutput` is a field that a Claude Code `PostToolUse` hook returns to replace a tool's output before it is sent to Claude. A related field, `updatedMCPToolOutput`, does this for MCP tools only. Prefer `updatedToolOutput`, since it covers built-in tools as well. One exception applies to both: in a Cowork cloud session, Claude Code ignores them for some tools, such as `AskUserQuestion` and `ExitPlanMode`, and Claude reads the original result.